**Fallback won't supply a summary that safeguards declined**

An application might assume that another model steps in whenever the Claude API returns `stop_reason` `refusal`. One case where none does is a refused summary during compaction. Nothing is written, no fallback runs, and the original messages have to be retained. With threshold compaction, the response gives a further sign of this outcome: a `compaction` block that has `null` as its `content`.